`oauth.authorizationUrl` and `oauth.tokenUrl` are a pair of string settings in a Claude Desktop on 3P `managedMcpServers` entry that uses "Bring your own client" OAuth (`oauth.mode` `byo`) for a remote MCP server. They exist only for identity providers that don't serve a `.well-known` discovery document. Neither is set alone, and both require `oauth.clientId`.

```json
"oauth": {
  "mode": "byo",
  "clientId": "<client-id>",
  "authorizationUrl": "<authorization-url>",
  "tokenUrl": "<token-url>"
}
```